**Before and after: rewriting request fields for Claude Opus 5.5**

Here is part of a Messages API request body in which only the model ID was updated. Claude Opus 5.5, as launched on September 22, 2026, rejects two of these fields with a 400 error.

```json
{
  "model": "claude-opus-5-5",
  "thinking": {"type": "disabled"},
  "tool_choice": {"type": "any"}
}
```

The corrected fragment is shorter:

```json
{
  "model": "claude-opus-5-5",
  "tool_choice": {"type": "auto"}
}
```

**Why `thinking` is gone.** Thinking can't be turned off on Claude Opus 5.5. Changing the value to `thinking: {"type": "enabled", ...}` is no repair, since that form returns a 400 error too. Leave the field out and use the effort parameter when you want shallower or deeper thinking.

**Why `tool_choice` became `auto`.** The two types that force tool use, `any` and `tool`, both return a 400 error on Claude Opus 5.5. Claude Fable 5.1 has the same restriction. The replacement is `auto` combined with strict tool use.

**A third field to inspect: the computer use entry in `tools`.** This edit depends on the platform. When Claude Opus 5.5 is called on the Claude API or on Claude Models on Google Cloud (Google managed), computer use needs the `computer_toolset_20260801` toolset, and the earlier `computer_20251124` tool produces a 400 error. Amazon Bedrock was the stated exception at launch, because `computer_20251124` kept working there. A codebase that passes its tests on Bedrock can therefore still fail when the same tool list is sent to the Claude API.